"Ever-boarding" is Anthropic's term for always-on onboarding. After new employees finish their initial onboarding, Anthropic offers them a variety of ever-boarding programs. These programs explore AI's capabilities and limitations in depth, along with evidence-based practices for working on human-agent teams. Anthropic described them in its August 20, 2026 post on Claude Academy, saying that in a field moving this fast, continuous learning is an expectation for every role.